A nightly sync job at a food-delivery startup begins logging "not found" errors for a Slack channel whose Claude data a teammate cleared that afternoon. On the same day, an attempt to clear a different channel came back as a bad request.

Both status codes have a known meaning in the Claude Tag API, which is in beta for Claude Enterprise organizations only. Once a channel is removed, requests with that channel's `slch_` ID return `404`, so the sync job should drop the ID from its list. The channel's settings and Bundle attachments are gone at once, and the remaining data is deleted in the background. When the removal request itself returns `400`, the developer checks the channel removal rules, found among the Claude Tag channel and workspace rules. Other failures are covered by Claude Tag API troubleshooting.